# How to page through an organization's API keys with curl

The List API Keys endpoint of the Claude API, `GET /v1/organizations/api_keys`, uses cursor pagination: instead of a page number, you send the ID of an object and receive the page next to that object.

**Step 1: request the first page.** The basic call needs no query parameters.

```bash
curl https://api.anthropic.com/v1/organizations/api_keys \
    -H 'anthropic-version: 2026-10-21' \
    -H "Authorization: Bearer $ANTHROPIC_API_KEY"
```

The `anthropic-version` header is an optional string for this endpoint. Because the call sets no `limit`, the page size is the default of 20 items.

**Step 2: pick a page size.** The `limit` query parameter sets the number of items per page and accepts values from 1 to 1000.

**Step 3: check `has_more`.** This boolean in the response tells you whether further results exist in the direction that you requested.

**Step 4: move forward.** The response's `last_id` is the last ID in its `data` list. Send it as `after_id` to get the page immediately after that object. Here the shell variable `LAST_ID` holds the `last_id` from the previous response:

```bash
curl "https://api.anthropic.com/v1/organizations/api_keys?limit=100&after_id=$LAST_ID" \
    -H 'anthropic-version: 2026-10-21' \
    -H "Authorization: Bearer $ANTHROPIC_API_KEY"
```

Repeat steps 3 and 4 until `has_more` is false.

**Step 5: move backward when needed.** The response's `first_id` is the first ID in `data`. Sent as `before_id`, it returns the page immediately before that object. Both `after_id` and `before_id` are optional strings.